**Single sign-on**, on each identity provider's page in a Claude parent organization, holds two settings that control who sees that provider: "Who can sign in with this identity provider?" and "Show this identity provider on the sign-in page?". The first offers two options, "Everyone at its domains", which is the default, and "Only people in its SCIM directory". Both settings are part of split domains, which route one domain through several providers and are in beta for parent organizations enrolled in centralized management, on Enterprise plans and Claude Platform.